A market stall owner with an Android phone has more orders than fit in a small panel on her screen. She wants to move through the whole list and ask a quick question right there, and she would like the panel to suit her background image.

Claude's Home Screen widgets, announced in beta by Anthropic on December 14, 2026, have three extra abilities on Android. Users can scroll through lists, type directly into a widget, and match the widget to their wallpaper.

Anthropic's store orders example on Android showed the first two: the list scrolled, and a typed "What sold best today" got an answer in the widget. Its prompt was: "Make me a Home Screen widget with the orders in my store's spreadsheet where I can ask questions about them."